**Adding background to a tool's result**

Hana's team built an internal tool that creates throwaway test databases. In Claude Code's auto mode, where a classifier model reviews actions instead of the user, she keeps typing reminders into the chat that each new database is disposable, hoping later steps are judged with that in mind.

A PostToolUse hook can supply the note for her. The hook's `classifierContext` field annotates a tool call's result, and the auto mode classifier reads it as application-provided context. Hana can have the hook for her database tool set `classifierContext` to a short statement about what the call created, so the explanation travels with the result.

The field requires Claude Code v2.1.236 or later, so teammates on earlier versions need to update before relying on it.